# Troubleshooting: An MCP Client Shows Out-of-Date Resource Data

**Applies to:** clients and servers using Model Context Protocol (MCP) version 2026-07-28.

**Symptom:** An AI application reads a resource (read-only data at a URI) such as `calendar://events/2027-06`. The calendar later changes, but the application keeps presenting the old availability.

## Check 1: Does the server offer updates for individual resources?

Look at the server's `resources` capability. Servers that support update notifications for individual resources declare `"subscribe": true` there.

## Check 2: Is the client watching the right URI?

A client monitors resource changes by sending a `subscriptions/listen` request, which returns a stream of update notifications. The URIs to watch must be listed in that request's `resourceSubscriptions` filter. Confirm that `calendar://events/2027-06` is among them.

## Check 3: Is the client handling the notification?

Whenever a watched resource changes, the server delivers `notifications/resources/updated` on the stream that resulted from `subscriptions/listen`. Make sure the client reads that stream and recognizes this notification name. Resource contents are fetched with `resources/read`, which returns the resource data with metadata, so that is the method to call for the current contents.

## Check 4: Is the cache reading `ttlMs` correctly?

A `resources/read` result includes two caching hints, as in this excerpt:

```json
{
  "ttlMs": 60000,
  "cacheScope": "private"
}
```

The unit of `ttlMs` is milliseconds, and the value is how long the client may consider the result fresh. A cache that treats `60000` as seconds would hold the calendar far longer than the 60 seconds intended.

While inspecting the cache, look at `cacheScope` too. The value `"private"` means that caches must not share the result across authorization contexts.